Self-hosting a session environment and giving that session a persistent memory store are incompatible choices on one of the Google-based routes to Claude. Memory stores are the beta Claude Managed Agents feature through which an agent retains information after a session ends. For sessions on self-hosted environments, they aren't supported on Claude Models on Google Cloud (Anthropic managed), even though that platform otherwise makes memory stores available through the Managed Agents API.